`display` is an opt-in key of the `thinking:` array, the extended thinking configuration in the Anthropic PHP SDK. Given the value `'summarized'`, it makes the response carry Claude's thinking text in summarized form. If the key is absent, Claude Fable 5/5.1/5.2, Mythos 5/5.1/5.2, Opus 4.7+ and Sonnet 5+ fall back to the omitted default, under which the thinking text comes back empty.

```php
thinking: ['type' => 'adaptive', 'display' => 'summarized'],
```